**Where does a conversation ID go so that it reaches my traces?**

*I'm using one shared Anthropic PHP SDK client for many chats. I tried to work out whether the ID is a top-level argument of `messages->create`, next to `model`. Is it?*

It goes in the request options instead. The Anthropic PHP SDK reads an OpenTelemetry conversation ID from `requestOptions`, under `openTelemetry` and then `conversationId`:

```php
$message = $client->messages->create(
    maxTokens: 1024,
    messages: [['role' => 'user', 'content' => 'Hello, Claude']],
    model: 'claude-opus-5-6',
    requestOptions: ['openTelemetry' => ['conversationId' => 'conv_42']],
);
```

Set this way, the ID `conv_42` belongs to that single Claude API call. That suits a shared client: each call passes the ID of the chat it is part of in its own `requestOptions`.